**My parser looks for `filename="..."` in `Content-Disposition` and finds nothing, even for plain ASCII names. What's going on?**

The Claude Enterprise Compliance API uses the RFC 5987 extended form for every file name, not just those with non-ASCII characters. A file download carries:

```
Content-Disposition: attachment; filename*=utf-8''<percent-encoded filename>
```

Parse the `filename*` parameter, percent-decode it, and treat the result as untrusted before using it as a path. Two other headers matter to client code. `Transfer-Encoding: chunked` is always set, because the content streams as a chunked binary response. `Content-MD5` is the MD5 digest of the bytes served, base64-encoded as RFC 1864 specifies, so base64-encode your own digest before comparing the two.